The Workday Developer Agent plugin for Claude Code is used through ordinary requests once setup is finished. A developer opens a Workday Extend project in the IDE (VS Code or Cursor) and asks Claude for the desired change. The plugin's marketplace listing suggests three prompts to try: "Scaffold a new page in my Extend app", "Add a business object" and "Fix this WQL query".